**Bedrock appears twice**

*Looking at the platforms for Claude citations, I see "Amazon Bedrock" and "Amazon Bedrock (bedrock-runtime)." Is that a duplicate? Which one actually counts?*

It is not a duplicate, and both count. Amazon Bedrock and Amazon Bedrock (bedrock-runtime) are named as two separate platforms, and each supports citations, the feature that has Claude return the passages from your documents that support its answer. On both, the Messages API status for citations is Available and the coverage is all models.

Whichever of the two your application uses, the listed support for citations is the same, so this feature gives you no reason to move from one to the other. Claude Platform on AWS is a third, distinct AWS entry with the same status.